`mcp.allowed_hostnames` entries in self-hosted Claude Managed Agents should each carry a port. An entry with no port allows every port, so name each port in use, as in `mcp.example.com:443`. A new private host whose DNS records you control also goes under `mcp.private_hostnames`, where the port is left out. Check both cases when setting up workload authorization grants (beta).